"Best Practices for Government: Expanding Claude Across Your Department", the Anthropic webinar scheduled for January 20, 2027, included Claude Managed Agents on its agenda. The item read: "Learn how Claude Managed Agents can run in the AWS environment you already trust". It was the last of four listed learning points for government departments, following items on what is needed beyond model access, who to bring in, and how to get started.